**Reference table: Anthropic's finance and operations agent templates**

Anthropic's pre-built finance agent reference architectures are templates that package the skills, tools, and data connections a financial services workflow needs. Five of them are grouped under finance and operations. The table sets out the tasks of each.

| Agent | What it does |
|---|---|
| General ledger reconciler | Reconciles general ledger accounts and runs net asset value calculations against the books of record |
| KYC screener | Assembles entity files, reviews source documents, and packages escalations for compliance review |
| Month-end closer | Runs the close checklist, prepares journal entries, and produces close reports |
| Statement auditor | Reviews financial statements for consistency, completeness, and audit-readiness |
| Valuation reviewer | Checks valuations against comparables, methodology, and the firm's review standards |

Two of the five measure their work against a named reference. General ledger reconciler uses the books of record for its net asset value calculations, and Valuation reviewer holds a valuation up against comparables, methodology, and the review standards of the firm itself.

Statement auditor is defined by the three qualities it looks for in financial statements: whether they are consistent, whether they are complete, and whether they are ready for audit.

Month-end closer produces journal entries and close reports while it works through the close checklist. KYC screener is the one whose output is addressed to compliance: after putting together entity files and reviewing source documents, it packages escalations so that compliance can review them. KYC here refers to the onboarding checks that a compliance team runs on new clients.